**Must an MCP server keep user state to ask for input?**

Keeping state about users is not a precondition for a Model Context Protocol (MCP) server that asks users for information. A server that chooses to store such state takes on obligations under the 2026-07-28 MCP specification: the storage MUST be guarded against unauthorized access, and the state MUST be securely tied to individual users in line with the security best practices guidelines. The mechanism that allows elicitation to work without stored user state is multi round-trip requests, where the client sends the original request again together with the user's answer.